A nonprofit program director gets a role spec draft from Claude Cowork that is accurate but doesn't sound like her organization. She also has little time to review it and can't tell which parts need the closest look.

Two habits improve the next draft. First, she drops an example she likes, such as a spec from an earlier hire, into the working folder, which is the folder on her machine that Cowork reads from. Cowork then matches the example's structure and voice. Second, she adds this line to her prompt:

```
flag anything you're not confident about
```

With uncertainty flagged, she knows where to look first when reviewing. The example deals with how the draft reads, and the added line directs her attention during the check.